**Getting a `404` through our Claude Enterprise MCP tunnel, even though the connection and TLS look fine. Ideas?**

Check the connector URL, because a `404` can mean its path is wrong. You're at the routing stage, where the proxy (`mcp-proxy`) passes the request to your MCP server. Here it logs one of two things: `request completed` with your server's status, or a proxy error. The proxy error troubleshooting cases cover `421` and redirects, so go there if you see either. Note that research preview tunnels in claude.ai follow this guidance only on release 3.0.0 or later.